**Q: I just became the Owner of our Claude organization, and our research staff keep asking for the clinical trials tool. Where do I add it for the team?**

What they want is the ClinicalTrials.gov connector, which gives Claude access to the NIH/NLM registry of clinical trials. On a Team or Enterprise plan, an organization Owner adds it in four steps:

1. Go to Admin settings > Connectors.
2. Click "Browse connectors".
3. Click "ClinicalTrials.gov".
4. Click "Add to your team".

This Owner path starts in Admin settings, which differs from the Settings > Connectors page that individual Claude users open to connect it.